A retail chain is retiring its old regional Slack workspace in favor of a new one. Raúl Mehta built several bundles for Claude there and is writing out their contents by hand, sure they'll disappear when he disconnects the old workspace.

He can skip the copying. In Claude Tag, the Claude integration for Slack, a bundle is owned by the Claude organization and is only bound to the workspaces and channels it's added to. Disconnecting a workspace deletes those bindings for that workspace and its channels. The bundles themselves stay available.

After disconnecting the regional workspace, Raúl adds the same bundles to the new workspace and its channels. Instructions set on the old workspace's and channels' pages are deleted with them, so those are what he should save first.